`end_turn` is not an automatic exit in Anthropic's example Python async tool loop for the Claude Messages API. After a response with that `stop_reason`, the loop checks for running calls, meaning calls answered with `status: "running"` that still lack a final result. Finding none, it ends. Finding one or more, it waits up to 30 minutes for one to finish and then sends the late results. If no call finishes within those 30 minutes, the loop ends.